A company running Claude in more than one cloud may want the higher output rate everywhere. On Claude Models on Google Cloud (Google managed), it should expect Google Cloud to manage quotas and rate limits. On Microsoft Foundry, it should target `-fast` model IDs and drop the `speed` field. The Claude API and Claude Models on Google Cloud (Anthropic managed) complete the list of four platforms supporting fast mode, though each model's availability has to be checked per platform.